Charts that have turned into pictures, missing transitions and absent skipped slides are the expected result of saving a Claude Slides deck as PowerPoint. Icons and shapes are converted to pictures as well. What remains editable after this kind of Download is the deck's text boxes, its tables, its pictures, the slide backgrounds and the speaker notes.